A delegate's row in **Manage access**, part of Claude Enterprise smart reports, lists the groups, departments, or cost centers that the person can run reports on. When a group is deleted, or a department or cost center value no longer exists, it disappears from the row and from the delegate's selections. An Owner, a Primary Owner, or a member of a custom role with both **Analytics** and **Identity & Access** permissions can open the row and choose new values.